A history teacher named Tobias wants to pass a conversation about lesson ideas to a colleague. A friend told him there is a button at the top of the Claude chat for this, but he can't find one and is about to take screenshots instead.

Claude can produce a shareable link in two steps. First, Tobias clicks "Share" in the upper right corner of the chat. When that button isn't visible, as in his case, he clicks the three-dot menu "···" next to the chat's title and selects "Share session" or "Share chat." Second, he clicks the "Copy link" button in the pop out, which copies the link so he can send it.

The link opens a snapshot of the chat. If the link is public, anyone who has it can view that snapshot. Team and Enterprise users can't share publicly.